**I just added my webhook URL in Zoom and my server immediately got a POST I wasn't expecting. What is it, and how do I recognize it?**

It is most likely Zoom's URL validation request, which Zoom sends when a webhook endpoint is configured. The webhook verification reference in the partner-built Zoom plugin (anthropics/knowledge-work-plugins repository) shows its JSON body:

```json
{
  "event": "endpoint.url_validation",
  "payload": {
    "plainToken": "random_token_string"
  }
}
```

Two fields identify it. The `event` value is `endpoint.url_validation`, and the `payload` object holds a string named `plainToken`. In the sample, `random_token_string` stands in for the token that Zoom sends. The request needs a response: your endpoint has to hash that token with your webhook secret and send the result back.